**Q: How much time did Claude Tag save at Moritz?**

The Claude Tag guide for startups (November 13, 2026) gives two figures for Moritz, an AI-native law firm where everyone from the CEO to paralegals asks Claude first. Questions that took up to 30 minutes of searching in Slack were answered in under two minutes. The end-of-shift update, drafted from the day's threads, went from about an hour of assembly to a five-minute edit.

Co-founder and CTO Stefan Mandaric said that a firm working across 44 countries generates hundreds of one-off questions a month that no one will ever build a feature for. In his account, Claude Tag answers them from the firm's own Slack history, and "Every answer is a thread with links, so institutional memory compounds."